`managed-agents-2026-04-01` is the beta header for Claude Managed Agents, including outcomes, the feature that has an agent iterate toward a rubric-graded result. Outcomes are in beta on the Claude API, Claude Platform on AWS, and Claude Models on Google Cloud (Anthropic managed). They are not eligible for zero data retention (ZDR), except for self-hosted Managed Agents under Legacy ZDR. Sessions are stateful resources, and their transcripts persist until you delete them.